When several configurations of a Claude API workload tie at the end of a measured latency search, the winner is not picked on the spot. A decision rule recorded after the baseline run, rule 5 of five, settles it. The report then names the others alongside the winner, separately for the result at no more than today's cost and the result within the cost limit; each such list is that result's tied set. Any latency target the user supplied gets a met or not met statement per result.